# Comparison: where Claude Code 2.1.268 brought two things into line

A number of changes in Claude Code 2.1.268 make one part of the product agree with another.

| Area | What changed | What it now matches |
|---|---|---|
| Cost figures | With `pricing:` set in `gateway.yaml`, signed-in Claude Code clients receive the Claude apps gateway's rates through managed settings | `/cost` and telemetry match the gateway's spend meter |
| System prompt on Bedrock, Vertex and Foundry | Environment, model and settings details are delivered as attachments | First-party sessions |
| Tool list on Bedrock, Vertex and Foundry | The list stays byte-stable across a conversation | First-party sessions |
| Some artifact permission prompts in VS Code | The "don't ask again" choice is omitted | The terminal |

The pricing match has two conditions: the `pricing:` key must be set, and the client must be signed in. The byte-stable tool list depends on how late-connecting tools are handled. They load deferred instead of rewriting the list.

Plugin management changed in the terminal and the editor together, with slightly different wording for each. In the `/plugin` menu, installing, enabling or disabling a plugin takes effect when the menu is closed, which removes the need to run `/reload-plugins` afterwards. The VS Code extension's Manage plugins dialog applies installs, enables, disables and uninstalls to open sessions, and no restart is needed.